The Playground plugin's data-explorer template for Claude Code covers how a data playground, a self-contained HTML page with controls and a live preview, should handle result size and sort order. For limit/offset it recommends a slider, giving a result count of 1–500 as the example. For ordering it recommends a dropdown paired with an ASC/DESC toggle (ascending or descending), with ordering by column as the example use.